**Is the `async_tools` line safe to drop from my new deployment?**

*I'm trimming a create call for a Claude Managed Agents scheduled deployment and took this field for boilerplate with no effect.*

Keep it: `async_tools` should be set on new deployments, and it does have an effect. With the value below, the session created by each scheduled run gets async tools:

```json
"async_tools": {"type": "enabled"}
```

Async tools change how a client answers calls, so review any client code of yours that answers calls for these sessions. In the Python SDK the same setting is the argument `async_tools={"type": "enabled"}` on `client.beta.deployments.create`. Scheduled deployments are a beta feature that uses the `managed-agents-2026-04-01` header.